`actor.type == "user_actor"` is half of the guard used in Python when looping over Usage and Cost Analytics API cost rows grouped by actor. The other half is `actor is not None`. The loop assigns `cost_row.group.actor` to a variable, tests both conditions, and only then reads `actor.user_id` along with `cost_row.cost.amount`. The same guard fits both month-to-date and daily queries for Claude Enterprise members.

```python
import anthropic

client = anthropic.Anthropic()

cost_rows = client.beta.organization.analytics.cost.list(
    starting_at="2026-06-01T00:00:00Z",
    actor_types=["user_actor"],
    group_by=["actor"],
    limit=1000,
)

for cost_row in cost_rows:
    actor = cost_row.group.actor
    if actor is not None and actor.type == "user_actor":
        print(f"{actor.user_id}: {cost_row.cost.amount}")
```